**The `@Claude` mention in Claude Tag**

In Claude Tag, which is Claude working in Slack, an `@Claude` mention guarantees a response in a channel. The mention isn't needed everywhere. In a one-to-one DM with Claude, every message reaches it without one. In a thread that Claude is already in, it reads every reply, so follow-up messages reach it with no new mention. Use `@Claude` when you want to be sure of an answer in a channel, and skip it in those two places.